**I'm new to projects in Claude. My plan is to make one big project and dump all my work files into it. Good idea?**

The better approach is to start focused and expand later. A Claude project is a workspace with its own instructions and knowledge base of uploaded files, and it's best to begin with one specific use case instead of trying to build a single project for everything. You might pick a product launch, a client account or an event you're planning, and upload the documents for that work. Starting small doesn't lock you in, since you can always add more content to the project as you go.